A wind farm operator's IT group already sends laptop inventory and VPN logs to Microsoft Sentinel. They want to see which machine and which app lay behind a given Claude event without asking the employee.

Each `Activity` in the Compliance API Activity Feed carries fields for this kind of join in a security information and event management (SIEM) system, whether Sentinel, Splunk, Datadog or Cribl:

- `actor.ip_address` joins to network, VPN and endpoint logs.
- `actor.user_agent` joins to endpoint and device inventory, and to the client app that made the request.
- `created_at` supports time-window correlation with any log source.

The enrichment rule has to check `actor.type` before reading the first two. Some actor types, such as `anthropic_actor` and `scim_directory_sync_actor`, carry no IP address or user agent. For those activities, `created_at` remains available for correlation.